**Making the proxy an agent's only way out in the cloud**

To leave a cloud-hosted Claude Code or Agent SDK agent with a single outbound destination, your proxy, place its containers in a private subnet that has no internet gateway. Then write firewall rules that deny every egress path other than the proxy. On AWS those rules are Security Groups, and on GCP they are the VPC firewall. These cloud-native network controls work alongside whichever isolation technology you chose, whether sandbox runtime, containers, gVisor or VMs.